**Three levels of mobile app access for a Claude organization**

Three choices cover how far members can reach a Team or Enterprise organization from the Claude mobile apps. Leaving the apps unrestricted is called No restriction. Letting only Claude for Intune through (iOS, on Enterprise plans that have set it up) is called Block unmanaged apps. Shutting out the mobile apps altogether is called Block all mobile apps. Owners select among these in the Mobile app restriction menu of Organization settings.